**Turning thinking on and choosing its intensity**

Two separate questions come up when you want `claude-sonnet-5-5` (Claude Sonnet 5.5) to reason before it answers: how to switch thinking on, and how to set how hard the model works at it. Each has its own argument to `client.messages.create` in the Anthropic Python SDK. Switching it on takes the first line below, and the intensity comes from the second:

```python
thinking={"type": "adaptive"},
output_config={"effort": "xhigh"},
```

Note that effort sits in `output_config` and not inside the `thinking` object. This mode is called adaptive thinking.